Piping a binary file or ordinary log output into a non-interactive Claude Code run by mistake is the usual reason for the error `stream-json input carried over 256M characters with no newline`, although one oversized message also causes it. Look at what is connected to stdin to find the cause. The run expects every message as a single newline-terminated JSON line, and that requirement comes from the flag `--input-format stream-json` in this command:

```bash
claude -p --input-format stream-json
```